**Choosing between a session and a stateless call**

Whether a later turn must see an earlier one decides which Claude Agent SDK (Python) interface fits. An interview that refines a bootstrapped threat model has to keep the first turn in view, so the April 22, 2026 Claude Cookbook vulnerability detection tutorial runs it with the multi-turn `ClaudeSDKClient`. Its other stages (find, triage, report) receive earlier results as prompt text and have no use for one another's tool transcripts. Each of those is an independent `query()`, as in this line, where `collect` is a notebook helper returning the text:

```python
triaged_text = await collect(query(prompt=TRIAGE_PROMPT, options=triage_options))
```